A cloud architect at a retailer already buys most services through one cloud vendor and wants developers' Claude requests to be served there. He isn't sure whether a company-run sign-in service can send traffic anywhere other than Anthropic directly.

In the Claude apps gateway, the destination is set by the `upstreams` section of `gateway.yaml`, one of the file's five required sections. An upstream is where inference goes, and the options are:

- Anthropic
- Amazon Bedrock
- Claude Platform on AWS
- Claude Models on Google Cloud (Anthropic managed)
- Google Cloud's Agent Platform
- Microsoft Foundry

If his company is on Microsoft's cloud, he configures Microsoft Foundry under `upstreams`; on AWS, he can choose Amazon Bedrock or Claude Platform on AWS. The gateway reads this file once, at startup.